**Auto-accept mode (Claude Code)**

Auto-accept mode is a Claude Code permission mode, one of the oversight levels that you cycle through with Shift + Tab. It automatically approves file edits and common filesystem commands like `mkdir`, `mv`, and `rm`. Other commands are not covered by that automatic approval, so Claude still needs your permission before running them.